The first 200 lines or 25KB: that is the most Claude Code loads into a session from the notes Claude keeps about your preferences and corrections. A session receives those notes only if auto memory is switched on for it; with the feature off, they aren't loaded. The file that this ceiling applies to is `MEMORY.md`.